**Q: Plugin install works in my terminal, but in a non-interactive job Claude Code only shows the command and exits 1. Bug?**

That is the expected behavior. Some plugins need their install command confirmed, and `claude plugin install` normally does this by asking `Run this command now? [y/N]`. If stdin or stdout isn't a TTY (an interactive terminal) and you passed neither `-y` nor `--accept-command`, Claude Code refuses the install, reports that the command was only displayed, and exits `1`.

To get through, supply the acceptance as a flag. `-y` accepts the displayed command, though it is ignored inside a Claude Code session. `--accept-command <sha256>`, available from Claude Code v2.1.271, accepts the command whose hash an earlier `--json` run reported in `shownCommand`. The two flags can't be combined.